**Q: Exit condition for tailing a Claude Managed Agents event stream in PHP?**

Break on a `session.status_idle` event whose stop reason is anything other than `requires_action`, then close the stream:

```php
foreach ($stream as $event) {
    // handle the event; answer paused calls here
    if ($event->type === 'session.status_idle' && $event->stopReason->type !== 'requires_action') {
        break;
    }
}
$stream->close();
```

Here `$stream` comes from `$client->beta->sessions->events->streamStream()`. The `requires_action` reason means the session is idle because it is waiting on you, for example for an allow or deny on a paused tool call. Keep iterating in that case. Answer each paused call when you handle that call's own event, such as the `agent.tool_use` event marked `ask`, rather than at the idle event.